**Q: I installed the Zoom plugin for Claude. Does it have anything on running Zoom tasks from a server, where nobody logs in?**

Yes. The Zoom plugin, a partner-built Claude plugin in the GitHub repository anthropics/knowledge-work-plugins, includes a use-case guide titled "Backend Automation with Server-to-Server OAuth." It belongs to the plugin's general skill, at `partner-built/zoom-plugin/skills/general/use-cases/backend-automation-s2s-oauth.md`.

The guide covers automating Zoom account operations with Server-to-Server OAuth, often shortened to S2S OAuth, which it uses for machine-to-machine authentication. It walks through app setup in the Zoom Marketplace, token caching, user provisioning, meeting reports, Docker deployment, error handling and testing.